**Keeping a mod after its session**

A mod that Claude writes for you in Claude Code (v2.1.287 or later) is temporary unless you save it. This event-handling plugin is tied to the session that created it and doesn't load in others. Copy the mod's directory out of the session's mods folder, under `~/.claude/dev-mods/`, to somewhere you control, for example `~/mods/git-branch`. Do so before cleanup, because Claude Code deletes the mods folder when its age passes the `cleanupPeriodDays` setting.